**Descriptor requirements for `--control-fd`**

The descriptor passed to `--control-fd`, the option through which the Anthropic Sandbox Runtime (`srt`) receives config updates, must be a readable integer of 3 or above, since `0`-`2` are the standard streams. If srt cannot read it, srt exits with an error instead of running the command. A channel that dies before delivering a single update takes the command down with it. One that dies later is reported, and the command keeps running under the config last applied.

```bash
srt --control-fd 3 -- npm test
```